Original authorship, intentional submission to Anthropic, and the aim of being included in or documenting a product that Anthropic owns or manages (the "Work") together decide what the contributor terms for claude-tag-plugins cover. Changes and additions to something that already exists qualify alongside wholly new material. Work that meets these conditions is called a "Contribution" in version 2.2 of the project's Individual Contributor License Agreement.